**Q: I'm a regular member of my company's Claude for Work team, not an admin. I'd rather web search didn't factor in where I am. Do I have to ask IT to change it?**

You can handle it yourself. Team members on Claude's commercial plans can open their own settings and disable the use of their individual location data to enhance product features like web search. That's the optional use, in which Claude may work out your city or region from your IP address to find local results.

One thing stays on regardless of your choice: Anthropic's mandatory location inference for security and anti-abuse. It works at the country or region level, draws on IP address and other signals, and can't be toggled off.